Inference hooks for Claude Enterprise execute on Anthropic's servers, at the point after a request has left the client and before the model runs. This placement means the check by the organization's AI security server applies uniformly to every governed request, across all Claude products in the organization. Nothing has to be installed or deployed on user devices. File checks, a beta part of Inference hooks, run on Anthropic's servers as well, although their coverage is limited to some uploads on claude.ai.